**Values of `cfg.image_prune_strategy`**

`cfg.image_prune_strategy` chooses how the computer-use-best-practices quickstart, part of Anthropic's claude-quickstarts repository, removes old screenshots from the conversation history. The default is `"interval"`, and two other values are accepted:

```python
cfg.image_prune_strategy = "none"
cfg.image_prune_strategy = "simple"
```

With `"none"`, pruning is disabled entirely and every screenshot is kept. With `"simple"`, only the last N images are kept, which the README calls cache-hostile and offers for comparison with the default.